Running the MultiVI model requires mudata 0.2.0 or later, and veloVI requires at least scvelo 0.2.5. The current scvi-tools API needs scvi-tools 1.0.0. Other floors exist for improvements: torch 2.0.0 for performance, anndata 0.9.0 for MuData support, and scanpy 1.9.0 for selection of highly variable genes (HVG). These minimums, along with the advice to pin versions so that results are reproducible, come from `environment_setup.md` in the scvi-tools skill of Anthropic's Bio-Research plugin.